**Q: I'm wiring up a client for the Claude API's beta organization endpoints. It looks like updating an API key and retrieving one share the same URL and differ only in the HTTP method. Am I reading that correctly?**

Yes. Both endpoints use the path `/v1/organizations/api_keys/{api_key_id}`, and the method decides which one you reach:

```
GET  /v1/organizations/api_keys/{api_key_id}
POST /v1/organizations/api_keys/{api_key_id}
```

POST is Update API Key, and GET is Retrieve API Key. In both, `{api_key_id}` is the ID of the key you are working with. Enabling, disabling and revoking a key also use POST, but each has its own path, formed by adding `/enable`, `/disable` or `/revoke` after the key ID.